**Transparent retry of a refused non-streaming Fable 5 turn**

A non-streaming request that Claude Fable 5's safety classifiers refuse can come back answered by Opus 4.8 without any retry code of your own. In the Anthropic Python SDK this happens when the client carries `BetaRefusalFallbackMiddleware` and the beta Messages call runs inside the fallback state's context. The request still names `claude-fable-5`, while the returned `model` value tells you who answered. The wrapping pattern is a `with` block on a `BetaFallbackState`.

```python
from anthropic import Anthropic, BetaFallbackState, BetaRefusalFallbackMiddleware

client = Anthropic(middleware=[BetaRefusalFallbackMiddleware([{"model": "claude-opus-4-8"}])])
state = BetaFallbackState()
messages = [{"role": "user", "content": "Hello, Claude"}]

with state:
    message = client.beta.messages.create(model="claude-fable-5", max_tokens=1024, messages=messages)
print(message.model)
```